A company whose cloud usage changes after it has committed may be left with a portion that it doesn't use. Either a rebate for that unused portion or a complete release from the commitment is the remedy promised by Archera, the cloud commitment platform that connects to Claude. According to Archera, this cover belongs to its Guaranteed Commitments, the standard cloud commitments that it backs.